A growth engineer launches product experiments and then loses track of the follow-up: checking the groups a day later, widening the rollout, shipping the chosen version weeks on. He wants the whole job carried from start to finish.

Boris Cherny calls this the vertical slice of engineering work, as opposed to the horizontal slice of shared daily chores, and said that for his team it is Claude Tag. In the Ramp episode of Office Hours with Boris Cherny, he described having Tag ship an experiment. It makes the experiment and lands the PR. It sets itself a reminder using a routine, checks in the next day that exposures are balanced, and cranks up the exposure. Maybe a couple of weeks later, it puts up another PR to ship a variant.

Cherny said he made the initial request and stamped the pull request, "but the rest was just Claude."